**The Guests setting** was added to the Add channel and Add workspace forms in Claude Tag admin settings with the Claude Code 2.1.274 release. Owners can pick Inherit, Allow, Channel only or Restrict up front. The release also improved Claude's live progress checklist in Slack: it is capped at 2,000 characters and reposted at most every 15 minutes in busy threads, with older "Latest task list" links updated.